Claude Managed Agents is a hosted agent service on Claude Platform. Anthropic runs three things for it: the agent loop, the sandbox, and the underlying infrastructure. The developer's job is to define the agent, which means choosing its tools, skills, model and system prompt. Because the loop runs on Anthropic's side, an application built on Claude Managed Agents does not contain its own code for driving the agent from one step to the next.